Calling Claude from an iPhone or Mac app without embedding an API key or operating a proxy is possible when the app's requests go to the Claude API at `api.anthropic.com`. The device makes the calls itself, and the charges land on the developer's workspace. The authentication method that allows this is App Attest, which covers iOS and macOS apps and isn't available for requests sent anywhere else. It is used through the beta Claude for Foundation Models Swift package.